**Where sandbox tool results appear in Managed Agents on Amazon Bedrock**

A developer searching only `agent.tool_result` events for the outcome of a sandbox tool call will usually miss it. Calls routed to the sandbox normally produce a different event type, including when the sandbox fails to start or goes unresponsive. In the beta Managed Agents API on Amazon Bedrock, that type is `user.tool_result`. Despite the `user.` prefix, a client cannot send it, and `agent.tool_result` is equally closed to clients.

```
GET /anthropic/v1/sessions/{session_id}/events?types[]=user.tool_result
```